**`ANTHROPIC_API_KEY` in the TypeScript MCP client**

`ANTHROPIC_API_KEY` is the environment variable holding the Anthropic API key that the TypeScript client from the Model Context Protocol (MCP) "Build an MCP client" tutorial needs for chatting with Claude. The client reads it only after connecting to the MCP server:

```typescript
const apiKey = process.env.ANTHROPIC_API_KEY;
```

When the variable is missing, the connection is still made and the server's tools are still listed. The client then prints "No ANTHROPIC_API_KEY found", suggests `export ANTHROPIC_API_KEY=your-api-key-here`, and exits without starting the chat loop.